**A security appliance that re-signs HTTPS traffic on company Macs**

Priya runs IT for an architecture firm whose web proxy decrypts and re-signs every HTTPS connection. She is rolling out Claude Desktop on 3P (third-party inference) to Macs and wonders whether she must configure certificates twice.

A proxy that performs TLS interception presents its own certificate authority (CA), so clients have to trust that CA. The Claude Desktop app trusts the operating system's certificate store. The agent, which is the Claude Code engine that the app runs for every session in the Claude and Code tabs, is covered too: on macOS the app configures it to trust the System keychain in addition to the bundled CA roots.

Priya therefore installs the corporate CA in the System keychain on each Mac. That normally works for both the app and the agent without extra setup.